A path such as `/etc/claude-code/.claude/skills/<skill-name>/` on Linux sits inside Claude Code's managed settings directory, under its `.claude/skills/` folder. An administrator who wants a skill stored there gone deletes that skill's directory. How a Claude Code skill is removed depends on where it came from, and this administrator procedure is the one for an enterprise skill.